**Publishing from the Claude directory submission portal**

The Claude directory submission portal, announced by Anthropic on September 25, 2026, leaves the timing of publication to the developer. A plugin must first be approved. After approval, the developer decides when to publish it in Claude. Anthropic's announcement lists this ability under the heading "Publish when you're ready."